Justin Steele's Python prototype, the starting point for Kindora, was built with Claude Sonnet writing the code. It took 3,000 funder matches, eliminated 90% of them as poor fits, and narrowed the list to about 75 worth pursuing. Steele and his wife Sally, co-founder of their nonprofit Outdoorithm Collective, applied to every funder on that list. They landed eight grants totaling $100,000 in the first year, most of them through cold outreach.